A zero output budget, written `max_tokens: 0`, makes a Claude Messages API call a prompt cache pre-warm. The API reads the prompt into the model, writes a cache entry at any `cache_control` breakpoint (the marker for where a cached prefix ends), and returns immediately with nothing generated. A user message is still part of the request, but only as a placeholder. Any string with non-whitespace content works, `"warmup"` for example, and it is read into the model but never answered.